To show how retail and e-commerce organizations use Claude to change their operations, Anthropic picked an e-commerce platform, a beauty company and a home shopping operator. Those three companies are Shopify and L'Oréal, both global businesses, and Korea's Lotte Homeshopping. Their deployments are the real-world examples in Anthropic's "The Enterprise AI Transformation Guide for Retail."